**What SSH needs first in a HIPAA organization**

Shell commands that Claude Science runs on a server or cluster over SSH have no sandbox around them. In a HIPAA organization, the **SSH** setting that permits them begins off, except where it was already on for the standalone app, and allowing it is the Owner's choice. That switch alone isn't sufficient, even for shell commands. Once Claude Science is set up, the Owner must also open **Organization settings > Claude Science**, accept a notice, and enable **Members' computers**. Claude Science isn't covered under the Business Associate Agreement (BAA).